**Delegating data exports and retention settings**

Ibrahim manages internal systems for an engineering consultancy. Whenever he wants a data export from the firm's Claude Enterprise organization, he waits for an Owner who is usually traveling.

A custom role with the Privacy admin permission removes the wait. Set to "Can view," Privacy shows data retention settings, export configuration, sharing settings, geolocation settings, and the US-only inference setting, all read-only. That level wouldn't let Ibrahim run an export.

"Can manage" does. It allows running data exports, editing retention periods, changing sharing settings, and configuring geolocation and US-only inference. The Owner should note that these come together, since Manage can't be limited to exports.

To grant it, the Owner sets Privacy on the role's Permissions tab in Organization settings > Roles, assigns Ibrahim's group, saves, and sets his role to "Custom." He then works from the Data and privacy page.